# Worked Example: One Install Through the Legal Builder Hub

A lawyer uses the Legal Builder Hub plugin, from Anthropic's claude-for-legal repository, to add a community skill. She starts by searching the registries that the hub watches and then asks to install one of the results:

```
/legal-builder-hub:registry-browser [query]
/legal-builder-hub:skill-installer [skill]
```

**The allowlist comes first.** Before reading any third-party content, the installer consults the admin-controlled file `~/.claude/plugins/config/claude-for-legal/legal-builder-hub/allowlist.yaml`, which declares the registries, publishers and MCP connectors that community skills may use. Suppose the skill's publisher is not listed. In `permissive` mode, the default, she gets a warning. In `restrictive` mode, which the README recommends for firm or enterprise deployments, the installer refuses.

**The skill is fetched and displayed.** Her install is in `permissive` mode, so she can continue past the warning. The installer fetches the skill and puts the complete raw `SKILL.md` in front of her, with nothing yet written. She does not get an AI summary in its place. The README's reasoning is that a skill doing something dodgy has to do it in text, and the raw display will show that text.

**Checks follow.** The installer trust-checks the skill and runs QA on it.

**Approval must be fresh.** Suppose she said earlier in the conversation that she wanted this skill. That remark does not count, because the installer is designed not to infer approval from previous messages and to write nothing to disk until she types a new `yes`. As defense in depth, it recommends doing the fetch and analysis in a read-only subagent, so that Write capabilities become available only after she approves.